A caller who could tell one denial from another could map out a federation rule's settings by trial and error. Anthropic prevents this in Workload Identity Federation (WIF) by making all assertion denials look identical. An expired JWT, a wrong issuer and a claim mismatch each produce the same response from `POST /v1/oauth/token`, so client code cannot learn the cause from it. That response is a `401 authentication_error` whose message is always `Authentication failed`.